**Q: In the Zoom plugin's createUser sample, what are the defaults, and how does it treat a failed request?**

`createUser` is the example function in the Zoom plugin for Claude (anthropics/knowledge-work-plugins) that creates a Zoom user with the axios HTTP library and the action `"create"`. When the caller gives no user type, it falls back to 1, meaning Basic. A comment marks the password as optional.

Two HTTP statuses get their own messages. A 409 is read as the user already existing, and a 400 is read as invalid user data, with the response's message included. Any other error is rethrown unchanged.

```javascript
if (error.response?.status === 409) {
  throw new Error(`User ${userInfo.email} already exists`);
}
if (error.response?.status === 400) {
  throw new Error(`Invalid user data: ${error.response.data.message}`);
}
throw error;
```